At a logistics company, an administrator creates a new credential for the MCP tunnel behind a shipment-tracking assistant in Claude Enterprise. He plans to close the browser tab and look the value up again on Monday, when the engineer who runs the tunnel stack is back.

That plan fails, because a new connect token is shown only once. The connect token is the secret that the tunnel client reads at startup, and an Owner (Owner or Primary Owner) creates it under **Connect tokens** on the tunnel's page in claude.ai. The Owner should send it through the company's secrets manager, where the engineer can collect it.

After receiving the token, the engineer records when it expires and then switches each install that uses the old token. The expiry date matters because the tunnel client disconnects soon after its token expires.